Treating AI as a thinking partner can help an educator improve a course's design, produce learning materials that hang together coherently, and build authentic assessments. The educator can do this in a way that shows students what responsible AI collaboration looks like. Faculty, instructional designers, and educational leaders learn this way of working in the Claude Academy course Teaching AI Fluency.